# Same error name, different endpoint

Three error codes in Claude Platform OAuth (beta) are shared by the pushed authorization request (PAR), token, and revocation endpoints on `auth.claude.com`. Each arrives in a JSON body with `error` and `error_description`, yet the cause or the next step depends on which endpoint answered.

**`invalid_request`.** From PAR or the token endpoint, it points to a required parameter that is absent or wrong. Typical cases are an omitted `state`, an omitted PKCE challenge, and a `user_profile_id` that doesn't name an active user profile in your own organization. From the revocation endpoint, it has two readings. One is a parameter fault: the request carried zero or several of `token`, `connection_id`, and `user_profile_id`, an ID was malformed, or a credential sat in the URL query string. The other concerns a user profile holding more connections than one request can handle. Some of them might already have ended, and you end the remainder by sending each `connection_id` separately.

**`invalid_client`.** At PAR and the token endpoint, either the client ID is unknown or the client assertion, the JWT that your identity provider signs to authenticate your app, failed a claims check. Open your app's **Client authentication history** in the Claude Console to see which check failed. That history keeps no record of the revocation endpoint, so a revocation `invalid_client` means comparing the assertion with the required claims by hand.

**`unauthorized_client`.** Everywhere, it says that the app isn't set up for this request. PAR and the token endpoint consume no authorization code and revoke no refresh token when they return it; on a refresh, the separate failed-refresh procedure applies. When revocation returns it, contact Anthropic support, or your Anthropic account team if you have one.